A hobbyist is building a terminal flashcard tool in Rust and wants Claude to draft cards from lecture notes. So far the program shells out to a Python script, which means every user has to install two toolchains.

The Claude API has a Rust SDK, launched in public beta on December 16, 2026. Its crate on crates.io is called `anthropic`, and one command adds it to the project:

```bash
cargo add anthropic
```

With the crate in place, the tool can call Claude directly from Rust, and the Python helper can go.

The beta status affects upgrades. Until the Rust SDK reaches version 1.0, a minor release can include breaking changes. Pin the version that the flashcard tool was tested with, and rebuild and test before moving to a newer minor release.